**Reads run freely and writes need sign-off by default, right?**

*That's how I assumed Claude Managed Agents (beta) treats shell commands that POST to outside services.*

No such split exists by default. The agent toolset's default permission policy, the setting that decides whether a tool call waits for approval, is `always_allow`, so `bash` commands run without anyone confirming them. The `bash` tool can send any request. Combine that default with `unrestricted` networking and nothing pauses the agent when it posts data, submits a form, calls an API or runs a script that changes data on an external site. To change this, consider setting the `bash` tool's permission policy to `always_ask` or `auto`, and use `limited` networking with an explicit host list where you can name the destinations.